After a podcast-notes agent produces an odd result, its developer wants to inspect the run in a browser, but her logs contain only an ID, `sesn_abc123`. In Claude Managed Agents (beta `managed-agents-2026-04-01`), that ID identifies a session, the run returned by `POST /v1/sessions`. The session's trace lives at a URL built from the ID:

```
https://platform.claude.com/workspaces/default/agents/sessions/sesn_abc123
```

The pattern is `https://platform.claude.com/workspaces/default/agents/sessions/<session_id>`. The `default` segment suits an API key in the Default workspace. If the key is not in the Default workspace, replace `default` with the workspace ID. Her key belongs to a separate workspace for the podcast project, so she swaps in that workspace's ID. She also updates her cURL script to print the full trace link whenever a session starts.